# Requirements triage: what an Inference hooks prompt frame can and can't support

Stakeholders bring wish lists to any policy project. This triage sorts five typical requests for an AI security server, the service that Inference hooks (for Claude Enterprise organizations only) call with a prompt frame before each governed inference request.

**"Review the system prompt and tool definitions." Not possible.** The transcript never contains system prompts, tool definitions, or Claude's hidden reasoning. It covers the conversation up to the current model call: message text, tool calls and results, extracted attachment text, and prior turns.

**"Run a byte-level check on uploads." Needs a different frame.** A prompt frame's `attachment` block offers `file_name`, `media_type`, `size_bytes`, and `text` when available, and binary parts of a `tool_result` become placeholder markers. Only the file frame, sent when **Check files** is on, can hold bytes.

**"Search document text for a phrase." Possible, with care.** The text can turn up in `attachment`, `text`, or `tool_result` blocks, so all three need scanning. If Claude was handed just a file path, the server sees only what tools return from that file.

**"Apply stricter matching to one tool's output." Possible.** Every `tool_result` block has a `tool_name` field, which spares a search for the earlier `tool_use` block, though the value can be `null` when unknown. Its `content` is newline-joined text, and `is_error` says whether the call failed.

**"Catch all phone use." Unreliable.** Matching `source.client` against `"mobile"` leaves holes. A phone's browser reports `"web"`, a mobile app can send `null` or no value, and someone steering a computer session from a phone can show the computer's value, for example `"cli"`.